**Two quick ones about Claude Opus 4.5: can I send it screenshots, and how recent is its knowledge? I found two different cutoff dates.**

Screenshots are fine as input. Claude Opus 4.5 accepts text and images, and it produces text as output.

The two dates measure different things. May 2025 is the reliable knowledge cutoff, meaning the date through which the model's knowledge is most extensive and reliable. August 2025 is the training data cutoff, three months later. When judging what Claude Opus 4.5 can be counted on to know, go by May 2025. For comparison, its recommended replacement, Claude Opus 5.6, has a reliable knowledge cutoff of October 2026.